**Q: Business API Inbox for WhatsApp on the Claude marketplace is aimed at sales and support people, right?**

That's right. Its listing describes the intended audience in one line: "For sales and support teams." The plugin comes from IniTech Software (TimelinesAI) and lets those teams handle a TimelinesAI WhatsApp Business API inbox from Claude. A salesperson or support agent could use it to spot the chats still needing a reply, respond or send an approved template, and then label, assign or close the chat. The team needs a WhatsApp Business API number connected to TimelinesAI.